Retrieval and synthesis are the only purposes for which stored memories are sent to third-party providers of large language models, and the transfer takes place under those providers' standard no-training API terms. Memories can be deleted upon request, the data remains the user's, and the maker does not train AI models on user content. These are the commitments stated in the Claude marketplace listing for Vertiso Memory, a memory layer for AI agents.